When the secret token on a chatbot server differs from the one in Zoom Marketplace, webhooks that Zoom Team Chat sends to the bot fail verification. The remedy is to compare the environment variable `ZOOM_VERIFICATION_TOKEN` with the Zoom Marketplace value and make sure the two match. The symptom of this mismatch is the error "Invalid signature", which the Team Chat webhook guide in the Zoom plugin for Claude (anthropics/knowledge-work-plugins) lists among its common webhook issues with "Wrong secret token" as the cause.